Claude Academy attaches learning to a Claude account rather than to an email address, so it has no option today to transfer learning to a new email. History on a personal account stays with someone who changes jobs. History on a company-managed account they are losing access to can't be moved, because merging accounts across different emails isn't supported. Completion badges already shared can still be verified at their public links.